**Q: Does Anthropic's knowledge-work-plugins repo have anything to help when a Zoom Video SDK app breaks on Linux?**

Yes. The GitHub repository anthropics/knowledge-work-plugins contains the Zoom plugin, a partner-built Claude plugin for planning, building and debugging Zoom integrations. Among its files is a troubleshooting guide titled "Common Issues and Solutions" for the Zoom Video SDK on Linux, found inside the plugin at `skills/video-sdk/linux/troubleshooting/common-issues.md`.

The guide groups problems by area: joining a session, audio, video, build errors and memory. It also has dedicated parts on SDK init error 7, on the GLib main loop that the SDK requires, and on the rule that SDK calls come from the main thread. A quick diagnostic checklist and a table of error codes follow those parts.